`anthropic-version` is a request header accepted by the Claude API's Get Invite endpoint (`GET /v1/organizations/invites/{invite_id}`), which retrieves an organization invite by ID. On this endpoint the header is an optional string. The example request includes it with the value `2026-10-21`, passed to curl as a header argument:

```bash
-H 'anthropic-version: 2026-10-21'
```